A developer on a real-estate listings tool opened a browser view of her Claude Managed Agents session with the ant CLI (version 1.32.0 or later):

```bash
ant beta:sessions connect sesn_011CZkZAtmR3yMPDzynEDxu7 --web
```

The `--web` flag serves the Claude Console's session viewer locally and prints its URL. The viewer loaded fine. Later she copied the same URL into a second browser, and it would not open.

That URL is single-use and short-lived: it can be opened once, and only within 2 minutes of being printed. Her first tab used up the one opening. Reloading the original tab does work, so she can refresh it freely. To see the viewer anywhere else, such as the second browser, she runs the command again and opens the newly printed URL within its own 2 minutes.